**I got a 429 from the Claude Messages API. Doesn't that always mean the same thing?**

No. A 429 status from `POST /v1/messages` can carry different error codes, so read `error.details.error_code` in the response body to see which one you hit. The beta reference for Create a Message lists `enforced_spend_limit_reached`, `ramp_limit_exceeded` and `schema_compilation_rate_limit_exceeded` with HTTP status 429, alongside `contract_spend_limit_reached`. The endpoint can also return the general HTTP errors that any method returns.

Streaming calls need extra care. The 429 status applies only when the API rejects the request before the stream starts. After that point the response status is already 200, and a later error arrives through the stream with no status of its own. Identify it by `error.details.error_code` if present, and by `error.type` otherwise.